**I'm new to Claude Platform and my manager wants to see how one key in one workspace used each service tier last week. What would that look like in Python?**

Use the usage endpoint of the Usage and Cost Analytics API (beta). Filter on the workspace and the key, then group by `service_tier`. With no time bucket set, you get one row for each tier, covering the whole week:

```python
client = anthropic.Anthropic()

rows = client.beta.organization.analytics.usage.list(
    starting_at="2026-09-01T00:00:00Z",
    ending_at="2026-09-08T00:00:00Z",
    workspace_ids=["wrkspc_01JwQvzr7rXLA5AGx3HKfFUJ"],
    api_key_ids=["apikey_01Rj2N8SVvo6BePZj99NhmiT"],
    group_by=["service_tier"],
)

for row in rows:
    print(f"{row.group.service_tier}: {row.usage.total_tokens}")
```

Swap in your own IDs, which you can look up with the List API Keys and List Workspaces endpoints or in the Claude Console. A Claude Console organization authenticates this Python SDK call with a Console Admin API key or another Admin API credential.